A property-management app opens a Claude Managed Agents session whenever a tenant files a maintenance ticket. The backend makes two calls each time: one creates the session, and a second sends the ticket text to get the agent moving. When the process crashes between the two, an idle session is left behind.

Both steps fit in one request. Since July 22, 2026, `POST /v1/sessions` has accepted an `initial_events` list that seeds the new session. The list holds as many as 50 events, of the types `user.message` and `user.define_outcome`. When it contains at least one event, the agent loop starts as part of the creation call. The app can place the ticket text in `initial_events` as a `user.message` event and drop the separate send-events request that it used to begin the work.